Featured snippets, People Also Ask, image packs and knowledge panels are four places on a search engine results page (SERP) where a competitor can show up. Working out which competitor appears in them is called SERP feature ownership in the competitor comparison step of `/seo-audit`, the search engine optimization skill of the marketing plugin that Anthropic publishes in the anthropics/knowledge-work-plugins repository on GitHub.